Two scripts at a print-on-demand shop touch the list of network addresses approved for its Claude Enterprise organization. One compares the list with the firewall config every morning; the other updates it when a warehouse comes online. The developer is unsure how many permissions each needs.

The Admin API has IP allowlist endpoints, in beta, with two scopes for an Enterprise Admin API key. The morning check needs only `read:ip_allowlist`, which reads the organization's IP allowlist. The updater needs only `write:ip_allowlist`, which both reads and replaces it. That is an exception: the other write and delete scopes on these keys do not cover read endpoints.

Since the write action is a replacement of the allowlist, the updater can read the current list first and build the new one from it. The primary owner selects either scope.